A research director at a biotechnology company sees two new Claude names announced side by side. She wants to know whether they are different models and which one is meant for an organization like hers.

Claude Mythos 5.2 is the same model as Claude Fable 5.2. The names differ by audience: Anthropic offers Mythos 5.2 for organizations in its Cyber and Life Sciences Verification Programs, which cover cyber and life sciences organizations. The condition is being in one of those programs, so the director's first step is to check whether her company is. If it is, Mythos 5.2 is the version intended for it. Otherwise, Claude Fable 5.2 is available on the Claude API, Claude Platform on AWS, Amazon Bedrock, Google Cloud, and Microsoft Foundry.